**My Claude Code plugin has to talk to an outside API and a database. Which part of plugin-dev should I lean on, and will it help with logins and tokens?**

Use mcp-integration. That skill in Anthropic's plugin-dev toolkit is for integrating external services, APIs, databases or tools into a Claude Code plugin through Model Context Protocol (MCP) servers. Authentication is among its topics, with patterns for OAuth, tokens and env vars. It also covers MCP server configuration (`.mcp.json` vs `plugin.json`), environment variable expansion for `${CLAUDE_PLUGIN_ROOT}` and user variables, MCP tool naming and usage in commands and agents, and integration patterns and performance optimization.